A colleague's screenshot shows a key picker on the workspace settings, but the admin of a pottery-class scheduling assistant sees no such field after choosing her own workspace in the Claude Console. Her organization happens to have legacy zero data retention (Legacy ZDR).

Legacy ZDR adds two clicks to attaching a customer-managed encryption key (CMEK) on Claude Platform. Having selected the workspace on the Data retention page, she must choose **Standard data retention**, which makes **Encryption key** appear. She then picks her Google Cloud KMS key and clicks **Save**. The second extra click follows saving: **Accept** on the data retention terms.

Attaching also calls for ticking the checkbox about having read the CMEK documentation and clicking **Confirm**. It can't be reversed, and deleting the key afterward leaves Anthropic unable to recover the data it protects.